**Spotting permanent cap removal in a code review**

A reviewer guarding against accidental loss of spend limits on Claude Managed Agents (beta) sessions needs to recognize the one-way removal in each language. PHP sends it through request options, as `requestOptions: ['extraBodyParams' => ['budget' => null]]`. Go expresses it as `Budget: param.NullStruct[anthropic.BetaManagedAgentsBudgetLimitParam]()`. Look for `.budget(Nullable::Null)` in Rust, `.budget(Optional.empty())` in Java, `budget: nil` in Ruby, `Budget = null` in C# and `budget: null` in TypeScript. Shell scripts using the CLI show `--budget null`, and a raw JSON body shows `"budget": null`.